**Q: We rerun the same report every month and I keep losing track of which version used which data. Does Anthropic's `/validate-data` skill have any advice on that?**

It does. The `/validate-data` skill in Anthropic's Data Analyst plugin recommends version control for analyses and gives four practices. Save queries and code in version control (git) or in a shared docs system. Note the date of the data snapshot used. When an analysis is re-run with updated data, document what changed and why. For recurring analyses like your monthly report, link to prior versions so that trends can be compared.